# Handoff note: what an Owner needs to connect a tunneled MCP server in claude.ai

Serving an MCP server through a Claude Enterprise MCP tunnel pairs a route in the tunnel stack with a custom connector in claude.ai. Adding the connector falls to an Owner or Primary Owner. When the route is already in place, the connector is all that remains.

**Before the handoff, check three things.**

- *Tunnel generation.* A tunnel page with a **Beta** badge, a **Beta token**, or no **Connect tokens** section belongs to a research preview tunnel. Read about upgrading from research preview first.
- *Exposure.* The connector URL names one path, yet the route behind it opens all paths on the internal host and port to Claude and to any process that can reach the proxy.
- *Authorization server.* If it is inside your network or its source-IP allowlist blocks Anthropic, the steps below may not apply. With no tunnel route for it, set up OAuth sign-in instead. With a route but no split metadata, set the Tunnel OAuth configuration instead.

**What to send the Owner.** Provide the authentication settings to choose, any OAuth client ID, and the connector URL. There is one connector per MCP server. Its URL combines route name, tunnel domain (from the tunnel's page), and server path, for example `https://docs.abc123.tunnel.anthropic.com/mcp`.

**What the Owner does.**

1. Go to **Organization settings > Connectors** and click **Add** or **Add connector**.
2. Choose the custom connector option, and select **Web** if the dialog asks for a type.
3. Enter the URL, check or enter the name, and choose the authentication settings.
4. Keep **Tunnel OAuth configuration** off, then click **Add**.

Finish by testing the tunnel with a tool call, which shows that the route works.